Which formats can Claude Platform's web fetch tool read? Text, HTML and PDF are supported, and the set may expand with no announcement. Because of that possible expansion, an application must not count on the tool to keep refusing a given file type. When a URL does return a content type that the tool doesn't support, the `web_fetch_tool_result` block holds an error whose code is `unsupported_content_type`.